incident-response is a skill in the Rootly plugin for Claude that investigates outages and active incidents with Rootly context. It is meant for requests such as investigating a failure, assessing impact, comparing simultaneous incidents, or choosing mitigation or responders. It is one of seven skills that the plugin includes, alongside others such as alert-triage and retrospective.